Leilani, a bootcamp student writing her first Zoom integration, has an access token but is unsure where it belongs in her request. The API Architecture guide in the Zoom plugin's rest-api skill answers directly: all Zoom REST API requests require a Bearer token in the Authorization header. The header is the word `Bearer`, a space, and the token:

```
Authorization: Bearer {access_token}
```

The rule covers every request, whether she lists recordings or schedules a meeting at `https://api.zoom.us/v2/`. In Node.js, the guide's client code sets the header like this:

```javascript
headers: {
  'Authorization': `Bearer ${this.accessToken}`,
  'Content-Type': 'application/json'
}
```

For the full authentication implementation, the guide points to its Authentication Flows page and the zoom-oauth skill.